**Reading the arguments Cowork passed to a tool**

The arguments of a Cowork tool call, whether the tool is built in or comes from an MCP server, can be exported as serialized JSON in OpenTelemetry monitoring (Team and Enterprise plans), provided the content capture settings include tool inputs. Long arguments arrive shortened: any single string longer than 512 characters is cut, and the whole value is capped at roughly 4K characters. The arguments are found in `tool_input`, an attribute of the `tool_result` event logged after a tool finishes.